**The 128-character warning for MCP tool names in Claude Code**

`Tool "mcp__<server>__<tool>" is not sent to Claude: its name has <N> characters and the API accepts at most 128` is the Claude Code message for an MCP tool whose name is too long. A tool supplied by an MCP server has a full name built as `mcp__<server>__<tool>`, and that whole string is what gets counted. Once it passes 128 characters, Claude Code holds the tool back instead of sending it to Claude. The `<N>` in the message gives the actual length. Claude Code classes this as a request error, and it applies in the CLI, the Desktop app and cloud sessions.